**What has to be true for the Tunnels page to show up in claude.ai? I'm checking before our MCP tunnel rollout.**

Check two things. First, you need to be an Owner (Owner or Primary Owner) in an organization on the Enterprise plan. Second, no compliance configuration in that organization can rule out tunnels. When something is off, **Tunnels** is missing from **Organization settings**, or its link opens a different settings page. If both conditions hold and the page is still missing or still redirects, ask your Anthropic account team for access to MCP tunnels. The page's address is https://claude.ai/admin-settings/tunnels.